Streaming refusals, in which a safety classifier stops a Claude response while it streams, affect four kinds of apps. The first shows text to users as it arrives. The second acts on partial output, such as a tool call, before the response ends. The third keeps a conversation going after a stream stopped early. The fourth follows the events of a session in Managed Agents, which is in beta.